An MCP connector lets Claude reach an external service and its data, while a skill gives Claude a procedure to follow for a task. Some of Anthropic's partners supply skills that are designed to be used together with their own MCP connectors. In the Claude apps (claude.ai and the Claude desktop app), skills with that origin and that purpose are known as partner skills.